Bringing a new plugin marketplace into a Claude Enterprise organization cannot be scripted from start to finish with the plugin endpoints. Creating the marketplace and connecting it to a repository happen in claude.ai, as does deleting it later. The part open to automation is the content check that comes before connection, which the Plugins API offers as `POST /v1/organizations/plugin_marketplaces/validate_repository` and `POST /v1/organizations/plugin_marketplaces/validate_archive`.